Tomás maintains a Windows app for a book club platform. Members who miss a discussion want one recording with everybody's voice in it, and nobody needs the speakers separated.

The callback that fits is `onMixedAudioRawDataReceived(AudioRawData* data)` in the Zoom Video SDK. It delivers the audio of all participants mixed together as a single stream, and the Zoom plugin's raw audio capture guide, in Anthropic's knowledge-work-plugins repository, calls it best for recording an entire session. Its `AudioRawData` argument holds the raw PCM samples. In the guide's example, the delegate class derived from `IZoomVideoSDKDelegate` forwards each chunk to an `AudioCapture` helper, which writes the bytes to `audio.pcm`:

```cpp
void onMixedAudioRawDataReceived(AudioRawData* data) override {
    m_audioCapture->OnMixedAudio(data);
}
```

Audio from screen-shared content is separate from participant audio and has its own callback, `onSharedAudioRawDataReceived`.